Two issuer addresses that look alike to a person can still differ for Anthropic's Workload Identity Federation, which demands an exact match and answers a mismatch with `401 authentication_error`. To see what your identity provider actually wrote into the token, extract it:

```bash
jq -rR 'split(".")[1] | gsub("-";"+") | gsub("_";"/") | @base64d | fromjson | .iss' <<< "$JWT"
```

Set the output beside the address you registered and compare byte for byte, watching the scheme and any trailing slash. The printed value is the JWT's `iss` claim, and the registered one is `issuer_url`.